TypeScript LSP, a plugin for Claude Code listed in the claude.com marketplace, activates automatically once it is installed and the work involves TypeScript or JavaScript files. Its language server, the component that analyzes the code, runs in the background and provides real-time code analysis. Installation is the condition that comes first; after that, working with a TypeScript or JavaScript file triggers the activation.